Comparing two prompts side by side, or rolling back a change that regressed, depends on old agent configurations staying available. Claude Managed Agents keeps them through versioning: an update that changes an agent produces a new version, and sessions already running stay on the version they were pinned to at creation. To make a new session reproducible, name the version when calling `POST /v1/sessions`, using `{type: "agent", id, version}` for the `agent` field. Passing only the ID string selects whichever version is latest.